Anthropic's knowledge-work engineering plugin includes six skills. In this plugin a skill is domain knowledge that Claude uses automatically when it is relevant, which sets it apart from a slash command, an explicit workflow that the user invokes. The six skills are `code-review`, `incident-response`, `system-design`, `tech-debt`, `testing-strategy` and `documentation`.